**Decision guide: who should be assigned the Claude Office add-in?**

When an admin deploys the Claude Office add-in through the Microsoft 365 Admin Center, the Users screen comes after the manifest upload and before **Accept permissions**. The setup wizard in Anthropic's `claude-for-msft-365-install` plugin treats this screen as a real decision, and the answer depends on how the configuration was split earlier in the run.

The add-in reads per-user extension attributes first and falls back to manifest parameters. Extension attributes are values, such as a personal gateway token, that are written to an individual user with an `az rest PATCH`.

| Situation | Assignment |
|---|---|
| Nothing varies per user, so the per-user config step was skipped | **Entire organization** is fine |
| Per-user extension attributes were written | **Specific users/groups**, matching exactly the users who were PATCHed |
| First deployment | **Just me** or a pilot group, widened after it is confirmed to work |

The exact match matters in the second row because anyone assigned the add-in without having been PATCHed would open it with no config.

Starting narrow carries little cost, since the assignment can be changed later without redeploying. An admin can therefore begin with **Just me**, check that the add-in works, and then extend it.

Whichever option is chosen becomes part of the record. The wizard's last instruction to Claude is to append the assignment scope, together with the final manifest path, to the setup log at `~/Desktop/claude-for-msft-365-install-setup.md`.